**When is the auto mode classifier in Claude Code something other than Sonnet 5?**

The classifier, the model that reviews actions in auto mode, defaults to Claude Sonnet 5. These are some of the sessions where it can differ, and when several match, the earliest one in this order wins:

1. A session with an Anthropic-configured classifier model uses the configured model. The debug log shows which one it is.
2. A session running on Claude Sonnet 4.6 uses Sonnet 4.6.
3. A session with `ANTHROPIC_DEFAULT_SONNET_MODEL` set uses the model named in that variable, except that Claude Sonnet 5.5 or later, or Opus 5.5 or later, results in Sonnet 5.

So a Sonnet 4.6 session with the variable set gets Sonnet 4.6, unless Anthropic has configured a classifier model for it.